Before leaving on holiday, Ines set a Claude Code cloud session to plan mode, one of the permission modes that determine what Claude does without asking. On her return she finds that the session's Anthropic-hosted environment has expired, and she wonders whether reopening it will drop her into some other mode.

It won't. When you reopen a session whose Anthropic-hosted environment expired, Claude Code resumes it in the permission mode it was in, so Ines is back in plan mode. The same applies at companies that run cloud sessions on a self-hosted environment: if a self-hosted runner released a session while it was idle, sending a message to that session resumes it in its earlier permission mode. Should Ines want a different mode, she can pick one from the mode dropdown while the session runs, as long as it's outside Projects.